**Q: I've used the Admin API to manage workspaces and API keys before. I just moved to a team on Claude Enterprise. Same endpoints apply, right? And what about restricting IP addresses?**

The workspace and API key endpoints don't carry over. In the Admin API, workspaces, API keys and rate limits are available to Claude Console (Claude Platform) organizations and are not available to Claude Enterprise (claude.ai) organizations. Both types call paths under `https://api.anthropic.com/v1/organizations/`, but each is given a different subset of endpoints and uses a different Admin API key.

For IP addresses the answer is better. The IP allowlist endpoints are offered to Claude Console and Claude Enterprise organizations alike, and they are in beta for both.